**Raw exports compared with the consolidated dataset in root-cause-capa**

Claude for Manufacturing joins a plant's systems and exports into one consolidated dataset. Its root-cause-capa skill nonetheless reads two inputs raw, on purpose.

| Question | Which data governs | Reason |
|---|---|---|
| What did the sensors record? | Raw historian export | No workbook tab carries a high-frequency sensor trace. |
| What was measured at inspection? | Raw inspection export | A computed control chart needs the measurement as the gage wrote it, not a normalized value. |
| Which lot, which work order? | Consolidated dataset | On identity, the dataset still wins. |

Lot identity has a known gap on one ERP. Receipts in Infor M3 carry no lot, so the skill asks for the link between lot and receipt and treats that link as unverified until it is confirmed.

The skill computes four pattern checks:

1. SPC (statistical process control) drift
2. clustering by lot, shift, operator, machine and tool change
3. correlation with a maintenance event
4. recurrence

These checks fall under the rule "Compute, do not eyeball." Code calculates the control limits, run rules and group comparisons, and Claude is told to interpret what the calculation returns. The skill gives a practical reason: if someone glances at a data file and asserts that a process "was drifting," a quality manager will test that claim before any other, and making it is the fastest way to lose the room.